**Q: Extra training data can only make a language model better, right? Fine-tuning seems like a free upgrade.**

That assumption skips the main risk. Fine-tuning takes a language model that is already pretrained and trains it further on additional data. The model then starts to represent and mimic the patterns and characteristics of that dataset. This is why the technique can adapt a model to a specific domain, task, or writing style.

The same mimicry is the hazard. What's in the dataset can affect the model's performance and its biases, so both the data and its potential impact need careful consideration. For Claude specifically, the Claude API does not currently offer fine-tuning; your Anthropic contact is the person to ask about exploring it.